**What does `memory_precondition_failed_error` mean? I copied a request from a coworker and have no idea what the `precondition` part does.**

The `precondition` is an optional guard on UpdateMemory in Claude Managed Agents (beta). It carries the SHA-256 hash of the content you expect the memory, a text document in a memory store, to have:

```json
{
  "content": "New text",
  "precondition": {"type": "content_sha256", "content_sha256": "<hash>"}
}
```

When that hash doesn't match, the request returns `409` with `memory_precondition_failed_error`. A hash copied from someone else's request is a likely mismatch, so read the memory again and build the update from its current content. Only `update` accepts `precondition`. Creating a memory doesn't take one, and DeleteMemory has a different optional parameter, `expected_content_sha256`.